When a text project document, identified by a `claude_proj_doc_...` ID, is deleted or does not exist, the Claude Compliance API answers with HTTP 404 and type `not_found_error`. Project files are not covered by this error. A call to `DELETE /v1/compliance/apps/projects/documents/{document_id}` gets `No project document found with the provided id, or it has already been deleted.` Requests for the document's content or metadata get `No project document found with the provided id.`